**In the sample hill-climb table, round 1 shows `492 (1.0×)` for output tokens. 1.0× of what?**

Of the baseline. In the example status table for a Claude eval hill-climb, round 0 is the app before any change, and its row holds the reference values: test 0.62, train 0.60, 19.8 s/turn, 480 output tokens, 3.1 tool calls and $2.60 per run.

Later rounds show three columns with a ratio to those values: `out toks`, `tool calls` and `$/run`. So 492 output tokens against 480 rounds to 1.0×. Round 1's 4.2 tool calls appear as 1.4× and its $2.97 as 1.1×. Round 2 is also measured against round 0: its 310 tokens are 0.6× and its $1.40 is 0.5×. The `test`, `train` and `s/turn` columns are plain numbers without ratios.